Keeping the prompt cache effective while Claude drives a desktop with the computer use tool takes one fixed marker and up to three moving ones. The fixed marker follows the system prompt and tool definitions. The moving markers sit on the final `tool_result` block of each of the latest turns and shift forward with every new turn. Marking several results of the same batch action, where Claude issues multiple calls in one turn, uses up slots from the limit of four while working as just one. These markers are `cache_control` breakpoints.